A full multi-asset drift review and rebalance prep is a different job from a brief on alternative investments. When an advisor wants to see the entire household, whether by asking outright or through wording that implies it, Claude states within the brief that its coverage stops at alts and names /portfolio-rebalance-review as the place for the broader work. That handoff is written into /alts-brief, the alternative-investments skill in Anthropic's Claude for Financial Advisors plugin.